**Indirect prompt injection through Claude API tool results**

Indirect prompt injection is an attack in which someone who can influence outside content embeds instructions in it that try to redirect Claude. Tool results are a common carrier, because they often hold material the developer does not control: webpages, inbound email, user uploads and third-party API responses. Treat that material as untrusted. In Claude API requests, keep it inside `tool_result` blocks and out of `system` prompts and plain user `text` blocks.